**Q: I've worked with plenty of Claude plugins. For Supermetrics, what are the tool names around querying data and discovery?**

The Claude marketplace listing for Supermetrics Marketing Analytics includes two tools with "query" in the name, `data_query` and `get_async_query_results`. Three more are discovery tools: `data_source_discovery`, `accounts_discovery` and `field_discovery`. There is also `instagram_insights`, the only listed tool named after a particular platform. These six are part of the 23 tools listed for the plugin, which is described as letting users query data, analyze performance and manage ad campaigns across 200+ platforms.